**Will linking a customer's Claude organization wipe the history on the profile I already use for them?** I'd hate to lose the usage record, and one of these profiles is archived.

**Answer:** Nothing is wiped. In Linked billing, a beta on the Claude API, you can link a user profile (the record in your organization that represents a customer) that already exists, and both its ID and its usage history stay as they were. There is no need to create a replacement profile just to start billing that customer's Claude organization.

The archived one is the exception: an archived profile can't be linked. Your other existing profiles qualify, subject to the usual rule that, within one app, a profile links to only one organization.